**Can someone walk me through what's actually running after a Kubernetes install of self-hosted Claude Managed Agents? I need to explain it at a design review.**

There are two halves, one per Helm chart. The `cma-server` chart applies the database schema and runs two servers behind a Kubernetes Service, in the namespace `cma-server`. The `cma-sandboxes` chart runs a dispatcher and the sandbox pods, in the namespace `cma`.

Work moves by polling: the dispatcher asks the server for work, and it gives each session a sandbox pod of its own. Inside that pod, a worker runs the agent's shell and file tools. For your review, that means tool execution happens in per-session pods in `cma`, apart from the servers in `cma-server`.